A freelance developer named Idris is about to pull the rules out of a client's inventory system and worries that one command could set off far more work than he intended.

In the Code Modernization plugin for Claude Code, steps run as agents. An agent is a separate Claude worker that does one job, such as reading one module or checking one rule, and then reports back. The heavy steps start many agents at the same time. The heaviest, `extract-rules`, started 50 to 200 agents in the runs made while the plugin was built, according to its README.

Idris gets warning before that happens. Every step that fans out says how many agents it will start, and `extract-rules` asks before a big run. The README also says to expect real usage on a large system and to begin with one module or unit as a pilot.